In the Claude API's error scheme, the pair HTTP 529 and `overloaded_error` means the service is temporarily overloaded. Two causes lie behind it: high demand on the API, or service capacity having been reached. The error is classed as retryable, unlike 400, 401, 402, 403, 404 and 413 responses, which are not. A client that receives it should resend the request using exponential backoff, which means waiting longer after each failed attempt.